**Q: I'm an Owner on our Team plan. I've hunted through the admin area for a "Claude Dashboards" setting and can't find one. Where do I control this?**

Claude Dashboards is now called Claude Data, and dashboards people already made keep working. On Team and Enterprise plans, Owners and Primary Owners manage Claude Data for the organization in **Organization settings > Artifacts** (claude.ai/admin-settings/artifacts). Look under **Templates** on that page.

For your Team plan, Claude Data is on by default. Enterprise plans differ: Claude Data turns on by default on November 20, 2026, unless an owner has already saved a setting. Two beta features, certified queries and live sharing, aren't controlled under **Templates**; they have their own settings under **Data**.